**The two `type` values for thinking content**

`thinking` and `redacted_thinking` (redacted thinking) are the block types in which the Claude API returns Claude's thinking. An application includes both in later requests, unchanged. Editing or reordering one, or dropping one from a run of blocks, brings a 400 `invalid_request_error`:

```text
messages.{i}.content.{j}: `thinking` or `redacted_thinking` blocks in the latest assistant message cannot be modified. These blocks must remain as they were in the original response.
```

Despite the word `latest`, the modified block can be in any assistant turn.